Twenty minutes remain before a history seminar, and an undergraduate wants a fast pass over the week's key dates. That evening he faces a longer session, because a final exam is two days away and he wants more ways to practice than flipping through cards.

The Quizlet plugin for Claude covers both moments. Its marketplace listing names exactly these cases: cramming for an exam and doing a quick review between classes. For the short break, he can generate flashcards instantly and go through them without leaving Claude. For the longer stretch, he can open the full set in Quizlet, where different study modes are available.

The choice comes down to where he wants to study. Reviewing within Claude suits the hallway; opening the complete set in Quizlet gives him the other modes when he has time for them.